**Worked example: following one personal-connector request through Claude Tag**

An organization on the Enterprise plan has Claude Tag, Claude working in Slack, turned on in a project channel. A member asks it there for a summary that draws on one of her own claude.ai connectors.

**Access.** Personal connectors are separate from the connections Claude Tag holds itself. Once she allows it, her connector serves her request and reaches whatever her account can. An Owner cannot switch personal connectors in channels off entirely, because no organization setting does that. Had this connector been blocked under Organization settings › Connectors, though, it would be blocked in the channel too. For organizations that handle protected health information (PHI), the consequence is that every unblocked connector must be treated as a tool that stays PHI-free.

**Posting.** An Owner has turned on `Require human review of every message`, an Enterprise option in the Personal connectors settings on the Claude Tag admin page. As the requester, she reviews the result before it posts. Her review governs what the channel receives; it places no limit on what Claude Tag read to produce the summary.

**Records.** The work done through her connector is recorded under her name. Actions Claude Tag takes through its own connections land in those tools' logs under its service accounts.

**Residue.** Suppose Claude Tag publishes the summary as an artifact. That is a page hosted on claude.ai, and Anthropic holds its contents until the channel's scope is removed or the organization's retention rules for shared artifacts delete it. An Owner checking afterward can open, edit, or delete the memory files for the channel and the workspace, and can see any scheduled work on the Activity page.